**An approved action shows up in a later turn**

Beatriz manages a deployment agent whose shell commands wait for a person's approval. Reviewing a trace, she opens the turn where the agent asked to run a command and finds no record of the command running.

Her session uses Managed Agents without async tools. There, the parent of a Claude API OpenTelemetry tool span, such as `anthropic.tool_use bash`, is the `anthropic.session.turn` span for the turn in which the tool runs. A turn is the agent's work on a session thread for one trigger.

For a tool use that waits for a `user.tool_confirmation` event, the tool runs in the turn that starts because of the confirmation. Beatriz should look under that later turn span. If the application denied the use in the confirmation, the API emits no tool span for it.